Most modern SaaS products have an API even if their pricing pages say nothing about one, according to Anthropic's Small Business plugin, and an API key section in the owner's account settings is proof of one even without documentation. That settings check, together with a search for "API" in the vendor's support knowledge base, comes after WebFetch attempts on `docs.<vendor>.com` or `developer.<vendor>.com` fail to resolve. The vendor's community forum is the last place to look. This sequence is laid out for Claude in the discovery file of the plugin's build-connector skill.